Among the listed topics of "AI as an Engineering Leadership Multiplier," the claude.com webinar dated Oct 8, 2026, two concern context and decisions. The first is using AI to rapidly synthesize complex technical, organizational, and business context into the key decisions, risks, and open questions that require attention. The second is raising decision quality by treating AI as a thought partner that pressure-tests decisions, challenges assumptions, and surfaces alternatives.